**Attribution to management in the S&P Global equity research tear sheet**

The S&P Global equity research tear sheet attributes earnings commentary to the people who made it. Its tear-sheet skill asks for phrasings such as "Management highlighted…" or "CFO noted…" in place of declarative claims. The aim, as the skill puts it, is for Recent Earnings Highlights to "feel like an earnings recap, not a press release summary."